Every quarter, a construction project manager named Kofi downloads a dozen status reports from different team sites and a colleague's shared folder, then uploads them one by one so that Claude can compare them.

With his work or school account linked through the Microsoft 365 connector, the downloads are unnecessary. Claude can search any SharePoint sites and shared drives that Kofi has permission to access, including team sites, communication sites, document libraries and shared OneDrive folders. It can also open files stored in his OneDrive and analyze their content without a manual upload. Kofi can ask Claude to locate the project specifications and reports, consolidate information from those scattered locations, and analyze trends across the documents. His existing permissions set the boundary of what Claude can search.